**Q: Migration ticket landed on my desk: Claude Sonnet 5 to Claude Sonnet 5.5. How much time should I budget for rewriting prompts?**

Probably very little. Prompts written for Claude Sonnet 5 should perform well on Claude Sonnet 5.5 as they are, with no edits. If you write new ones, the prompting patterns you learned for Claude Sonnet 5 are still a reasonable place to start.

While you plan the move, check what kind of work each prompt drives. If some of it is your hardest long-horizon work, meaning difficult tasks that stretch over many steps, an Opus model is a better choice for it than Claude Sonnet 5.5.